Attention, a sales automation company whose AI agents use Claude as their reasoning engine, estimated that it had automated more than 1.6 million hours of admin work. Anthropic's case study on the company gives the same estimate at a smaller scale: about 20 minutes of admin for each client interaction. The figure is Attention's own estimate, and the case study presents the recovered time as freeing sales reps to focus on closing deals.